Shortly before a demo, a QA tester finds that the support chat in an Android build misbehaves, and he has only a few minutes to check the basics. The `contact-center/android` skill in the partner-built Zoom plugin ships with `RUNBOOK.md`, described as a "5-minute preflight and debugging checklist", which is the place to begin. The skill, which covers the Zoom Contact Center SDK for Android, also links four supporting files. `concepts/sdk-lifecycle.md` deals with the SDK lifecycle, `examples/service-patterns.md` with service patterns, `references/android-reference-map.md` is an Android reference map, and `troubleshooting/common-issues.md` covers common issues. If the checklist does not settle his problem, the common-issues file is the troubleshooting one among them.